"What do I actually need before I can send anything?" asks a wedding photographer who codes on the side and wants Claude to draft gallery-delivery emails. So far he has pasted notes into a template by hand.

A first Claude API request needs two things. One is a Claude Console account: he signs up at https://platform.claude.com/, or signs in if he already has one. The other is a credential. He can install the `ant` CLI, Claude Platform's command-line tool, and run `ant auth login`, which is recommended for local development, or he can create an API key and set it as `ANTHROPIC_API_KEY`.

With both in place, the request can go out in any of three ways:

- cURL, sending a `POST` request to `https://api.anthropic.com/v1/messages`
- the `ant` CLI, using `ant messages create`
- a short program that uses an Anthropic SDK, such as the Python package installed with `pip install anthropic`